An ad agency's developer charts Claude spend by client code. Most rows are labeled, but some are blank, and his import job flags them as errors.

In the Usage and Cost Analytics API's reports by project and project tag (beta, header `analytics-usage-cost-2026-08-24`), some rows with no project or no tag value are expected. A project tag is a key and value on a project, such as a client code. The blank rows come in two kinds, and a report grouped by both project and project tag shows them apart:

1. Rows with no project ID, which have no tag value either.
2. Rows with a project ID but no tag value.

He can group by `claude_project_id` and the tag together, then show the two kinds as separate lines. Reports that include chat and session tags have separate guidance for a `null` `tags.claude_apps` value.